An audio mastering studio keeps its processing tools on its own machines and wants an agent to run them there. The agent also keeps notes on each artist's preferred loudness between sessions, and the developer expects those notes to live on the studio's disks as well.

Claude Managed Agents offers self-hosted sandboxes for the first part. With one, tool execution and the sandbox filesystem remain on infrastructure that the customer controls, which here means the studio's machines.

The notes are different if they sit in an attached memory store. Self-hosting doesn't relocate it: Anthropic still stores the memory store's contents and copies them into the sandbox for the session. Model inference is a third matter, decided by `inference_geo` in the agent's model configuration, a per-session override, or the workspace default when the agent has no pin.